Working out how to tackle an ambiguous project comes before any draft exists, and Miro's Kate Hostetler calls this "the messy, upstream part of the work." Speaking to Anthropic, the Senior Product Marketing Manager said this early stage is where her team increasingly looks for help, with final cleanup and formatting becoming the lesser use. The tool they came to treat as a first step was Claude Cowork.